The Abacum plugin for Claude has seven tools for input tables and edits among the 24 on its Claude marketplace listing. Their names are:

- `abacum_find_input_tables`
- `abacum_describe_input_table`
- `abacum_read_input_table_rows`
- `abacum_preview_input_table_edits`
- `abacum_apply_input_table_edits`
- `abacum_edit_input_table_values`
- `abacum_preview_version_edits`

Abacum is a business planning platform, and its listing says that Claude can only reach what the person's Abacum user can see.